# Statement of Facts and Argument Section Compared in brief-section-drafter

Anthropic's claude-for-legal repository contains a litigation-legal plugin whose brief-section-drafter skill tells Claude how to draft parts of a legal brief. Two of those parts, the statement of facts and the argument section, get separate guidance but share the same limits.

| Question | Statement of facts | Argument section |
|---|---|---|
| How is it ordered? | It runs chronologically unless there is a reason to depart from that order. | It usually opens with the legal rule and not with the facts, although house style may differ. |
| What does a citation point to? | Every fact cites the record, such as a page and line reference, a docket entry or an exhibit. | Every legal proposition takes a case citation with a pincite, meaning a reference to the specific page. |
| Is argument allowed? | It is not. The section persuades through selection and sequence. | Argument is the purpose of the section. |

The rule-first order is a default, as the skill's own qualifier shows: "(usually — house style may differ)". House style comes from the plugin's configuration file, which the skill loads along with the case theory.

Whichever part is requested, two limits hold. The output is a draft and never a finished brief: the skill says that each citation still has to be verified and each argument still has to be reviewed by a partner. The skill also states that it never files anything. Its note to the reviewing attorney carries the label "Draft only — not a filing."